**Design note: labeling Claude traffic in request logs**

Our logging layer records outbound URLs but not request bodies. We want each Claude request tagged with the Google Cloud offering that served it, and we want to know what else a URL can reveal.

**Hosts.** Claude Models on Google Cloud (Anthropic managed) is reached at `claude.googleapis.com`, with the workspace ID in the URL. Claude Models on Google Cloud (Google managed), which Google operates within its Agent Platform, has four host forms:

```text
aiplatform.googleapis.com
aiplatform.us.rep.googleapis.com
aiplatform.eu.rep.googleapis.com
{region}-aiplatform.googleapis.com
```

The tagger must accept all four. The Google managed offering can be called at a global, multi-region or regional endpoint, whereas the location for the Anthropic managed offering is `global`.

**Paths.** A Google managed request has `.../publishers/anthropic/models/{model}` in its path and ends in `:rawPredict` or `:streamRawPredict`. This Python function applies the rules:

```python
def offering(host, path):
    if host == "claude.googleapis.com":
        return "Anthropic managed"
    if ("aiplatform" in host
            and "/publishers/anthropic/models/" in path
            and path.endswith((":rawPredict", ":streamRawPredict"))):
        return "Google managed"
    return "other"
```

**What the URL shows.** The Google managed offering exposes Agent Platform prediction endpoints, whose format departs from the Claude API by placing `model` in the URL. The logs can therefore report the model for that traffic. They cannot report the version, since `anthropic_version` is in the request body.

**What the URL hides.** An Anthropic managed URL ends in a Claude API path such as `.../invoke/v1/messages`, and `model` is sent in the body. Per-model reports for that traffic need a value that the application logs itself.